**root-cause-capa: what survives redaction**

The root-cause-capa skill in Anthropic's Claude for Manufacturing plugin holds that redaction is not summarisation. When an internal 8D problem-solving report is prepared for a customer, the customer version keeps the requirement that was violated, the condition found with its measurements, the affected quantity and the containment across the locations that touch the customer, the root cause with its confidence, the corrective and preventive actions, and the dates.